Phase 7, Value System Discussion, of the Optimization Function Selection reference in the scientific-problem-selection skill of Anthropic's bio-research plugin directs Claude to discuss the user's belief system about what matters. There are four reflection questions. What drives the user: discovery and understanding, enabling others, solving problems or building things? What would make them proud: a paper in Cell/Nature/Science, a tool used by hundreds of labs, a treatment reaching patients or opening a new field? How do they want to be remembered? Whose approval matters?